**What did EvenUp say about Claude for PI cases? It was Opus 4.7, wasn't it?**

The model EvenUp named was Claude Opus 4.8. On Anthropic's Claude for legal teams page, EvenUp said that Claude Opus 4.8 "delivers a new level of reasoning, reliability, and long-context performance." It described PI law as presenting some of the toughest challenges for AI, since the work involves reasoning across large volumes of medical records and billing data, identifying critical facts and executing complex workflows consistently and accurately. EvenUp said that it adds proprietary PI data, domain expertise and purpose-built workflows on top of the model.